An operations lead named Dmitri is writing the on-call guide for a nightly job that removes old files through the Claude API. He wants to list the failures an engineer might see at three in the morning.

The job calls Delete File (`DELETE /v1/files/{file_id}`), a Files API endpoint in the beta reference. Four specific error codes are listed for it, and each arrives with HTTP status 400:

- `claude_code_key_creator_not_member`
- `cmek_key_disabled`
- `cmek_key_network_blocked`
- `organization_on_hold`

Since the four share one status, the number 400 alone does not tell them apart. The code itself appears in `error.details.error_code` in the response body. These four are also not the full set of possible failures: like any method of the Claude API, Delete File can return the general HTTP errors. Dmitri's guide gets four named entries and one catch-all entry.